**Federation issuer, service account, federation rule**

A federation issuer, a service account and a federation rule make up Anthropic's side of Entra Workload Identity on Azure Kubernetes Service (AKS). The issuer registers the Microsoft Entra tenant, the service account is the rule's target, and the rule matches the Entra token's claims. To create them in the Claude Console, open the Workload identity page at `platform.claude.com/keys/workload-identity`, click **Connect workload**, and pick the **Microsoft Entra** tile. The Admin API accepts the same values for teams that send them there instead of entering them in the wizard.